**Project source precedence in Claude Code**

The order of sources decides which claude.ai Project Claude Code sends for usage reports when several places name one. Outside cloud sessions, the first valid value wins:

1. The Project assigned by Anthropic's servers, for a Remote Control session running a claude.ai Project's thread
2. The `CLAUDE_CODE_ATTRIBUTION_PROJECT` environment variable
3. A Project set with `/project`, unless an administrator set `attributionProject` in managed settings
4. The highest-precedence settings file that sets `attributionProject`
5. The organization default from `attributionProjectPolicy`